**One deletion event covers every attached Bundle**

`ccr_agent_deleted` carries more meaning than its name shows. The Activity Feed records it when a Slack channel or workspace is removed from Claude Tag. Removing a channel also detaches that channel's Bundles, and the feed records no event for each of them. Treat the deletion event as detaching them all. The Claude Tag API is in beta and available to Claude Enterprise organizations only.